An instructor at a programming bootcamp is asked by a student whether employers actually let developers lean on AI to write software. One data point comes from Anthropic's The 2026 State of AI Agents Report. Nearly 90% of the organizations surveyed used AI to assist with coding at the time of the survey, which Anthropic and the research firm Material carried out in late 2025 among over 500 technical leaders in the United States. Anthropic called the result unsurprising given the growth of agentic coding over the previous 12 months. In the report, agents are systems that reason, make decisions and act autonomously, including on multi-step coding workflows. The instructor should be precise that the figure counts organizations surveyed, not individual developers.